**Briefing for open-source maintainers: scanning, reporting and disclosure at Anthropic**

*Scanning.* On October 8, 2026, Anthropic announced that it was launching OSS Scanner, a vulnerability scanner for the open-source ecosystem. The service is opt-in, so it applies to projects that choose to join. Anthropic said that those projects will receive thorough, periodic security scans by its strongest models, at no cost.

*Where the scanner came from.* OSS Scanner is informed by Anthropic's experience using Claude to find vulnerabilities during Project Glasswing. That project had been widened some months earlier: an article dated June 2, 2026 said Anthropic was extending Project Glasswing to approximately 150 new organizations, spread across more than fifteen countries.

*The record of reports.* Anthropic keeps a coordinated vulnerability disclosure dashboard. It is a running count of the vulnerabilities that Anthropic has found with Claude and reported to open-source maintainers. Besides the count, it holds identifier records and a disclosure ledger.

*Disclosure timelines.* In "Updating our coordinated vulnerability disclosure policy timelines", Anthropic announced that it was shortening its vulnerability disclosure window, which had been 90 days. The new length depends on severity:

| Severity of the issue | Earlier window | New window |
|---|---|---|
| High or critical | 90 days | 30 days |
| All other issues | 90 days | 45 days |

Both groups get a shorter window than before, and high- and critical-severity issues get the shortest one.